# The CMake template for a Zoom Meeting SDK app on Linux

The partner-built Zoom plugin in anthropics/knowledge-work-plugins includes a Meeting SDK Linux reference, and that reference supplies a CMakeLists.txt template for a demo program named `meetingSDKDemo`. The template can be read in three parts: settings, sources and linking.

**Settings.** The template demands CMake 3.16, compiles as a Debug build with C++11, and requires the PkgConfig and ZLIB packages. GLib, which the template describes as required for the main loop, is located together with GIO through pkg-config.

```cmake
cmake_minimum_required(VERSION 3.16)
set(CMAKE_CXX_FLAGS "${CMAKE_CXX_FLAGS} -std=c++11 -g -O0")
set(CMAKE_BUILD_TYPE Debug)
find_package(PkgConfig REQUIRED)
find_package(ZLIB REQUIRED)
pkg_check_modules(GLIB REQUIRED glib-2.0)
pkg_check_modules(GIO REQUIRED gio-2.0)
```

**Sources.** The executable is built from the main file `meeting_sdk_demo.cpp` and five event listener files, which cover the auth service, the meeting service, meeting reminders, participants control and recording control. Four raw data handlers follow under the comment "if needed": `ZoomSDKRenderer.cpp`, `ZoomSDKAudioRawData.cpp`, `ZoomSDKVideoSource.cpp` and `ZoomSDKVirtualAudioMicEvent.cpp`.

**Linking.** Three SDK folders are added as link directories: `lib/zoom_meeting_sdk`, its subfolder `qt_libs`, and `qt_libs/Qt/lib` below that same SDK folder. The executable then links against these libraries:

```cmake
target_link_libraries(meetingSDKDemo ${GLIB_LIBRARIES} ${GIO_LIBRARIES})
target_link_libraries(meetingSDKDemo gcc_s gcc)
target_link_libraries(meetingSDKDemo meetingsdk)
target_link_libraries(meetingSDKDemo glib-2.0)
target_link_libraries(meetingSDKDemo curl)
target_link_libraries(meetingSDKDemo pthread)
```